**What does the restock skill in Anthropic's Small Business plugin actually do?**

The `restock` skill, part of the Small Business plugin (`small-business` in the anthropics/knowledge-work-plugins GitHub repository), takes what a business is really selling, turns it into a reorder decision, and follows that decision into the books. For each item it computes sales velocity and a conservative stockout date. It then sizes the reorder and drafts both the purchase order (PO) and the email to the vendor. Finally it stages a matching entry, so that the bill can be checked against the PO once it arrives. The skill is explicit about its limit: "No PO is sent and no vendor is emailed without approval."